**Q: After years of building reports, my hunch is that when an AI analytics agent gets a number wrong, writing the query usually wasn't the real problem. Does Anthropic agree?**

Yes. Anthropic's article "How Anthropic enables self-service data analytics with Claude", published June 3, 2026, argues that analytics accuracy is "a context and verification problem, not a code generation issue." The authors place the difficulty in mapping a user's question to the right, current entities in the data model and knowing how to work with them. They add that analytics often offers no deterministic way of proving that an answer is correct. Once the mapping is right, they say, the execution and SQL become trivial.